A farm cooperative's crop planner needs three sections on its status page: the lead agent, the helpers it calls directly, and the many workers of a bulk soil-report job. The developer has been sorting them by matching agent names, which breaks whenever a name changes.

Claude Managed Agents (beta) supplies two fields for this. Every agent in a multiagent session runs in a thread, and `GET /v1/sessions/{sid}/threads` lists them (Python SDK: `client.beta.sessions.threads.list(session_id)`).

- `parent_thread_id` is null for the primary thread, the session-level stream with the coordinator's trace. The list includes this thread, so a count of helpers has to leave it out.
- `workflow_run_id` is non-null only on threads of a dynamic workflow run, a run the agent starts for work with many pieces. It is null on all other threads.

The bulk job's workers are the entries with a `workflow_run_id`.